**Data infrastructure for agents across an organization**

Agents operating across an organization bring volume, speed, and complexity that the underlying data infrastructure has to support. monday.com addressed this need during the rebuild of its platform around people and AI agents, putting investment into its data side at the same time as its agent layer. The name of that investment is monday DB.